Tomás runs a small scheduling app on Google Cloud and wants Claude to call his own functions, such as looking up open appointment slots. So far he asks Claude to print a keyword and matches it with string searches, which breaks often.

What he is imitating is tool use, and the Claude Academy course "Claude with Google Cloud's Vertex AI" has a module named "Tool use with Claude". The core lessons go through tool functions, tool schemas, handling message blocks and sending tool results. From there it moves to multi-turn conversations with tools and to using multiple tools. The later lessons cover the batch tool, tools for structured data, the text edit tool and the web search tool. Tomás can begin at "Introducing tool use" and work forward to the quiz.